**New admin here, and a little nervous. If my script removes a channel through the Claude Tag API, what disappears? Does the Slack channel itself get deleted? Can I restore anything?**

The Slack channel is untouched, but nothing on the Claude Tag side can be restored. Removing a channel with `DELETE /slack_channels/{id}` in the Claude Tag API, a beta API for Claude Enterprise organizations, is permanent. It deletes these from Claude Tag:

- the channel's settings
- its bundle attachments (bundles give a channel tools, credentials and network access)
- sessions and transcripts
- memory
- routines
- artifacts

Afterward the channel goes back to its workspace's settings, which can turn Claude on in it again. If your goal is only to keep Claude out, set `enabled` to `false` and skip the removal.